**If my mod calls `$.clock.now()` during a Claude Code mod test, it gets the real time of day, right? I want to compare it with a timestamp.**

It gets the mock time. Once the test calls `mock.clock(on)` from `claude-code/testing`, the mod's `$.clock.now()` resolves to the time on that mock clock, and the test reads the same value with `clock.now()`. The clock starts at `0` unless you pass a starting time in milliseconds, and it moves only when the test moves it.

```typescript
const clock = mock.clock(on, { now: 5000 })
expect(clock.now()).toBe(5000)
await clock.advance(1000)
expect(clock.now()).toBe(6000)
```

Compare your timestamp with `clock.now()`. A test that skips `mock.clock(on)` doesn't fall back to real time, because the mod's `$.clock.now()` then fails with `no implementation for clock.now`.